**`safe_mode` on Claude Code hook events**

`safe_mode` is an attribute on three hook events in Claude Code's OpenTelemetry export: `claude_code.hook_registered`, `claude_code.hook_execution_start`, and `claude_code.hook_execution_complete`. Its value is `"true"` when the session was started with the `--safe-mode` flag, and `"false"` in every other case. The attribute requires Claude Code v2.1.169 or later, so filters that rely on it apply only to those versions.